Developers who want to reach Claude through Google Cloud's Vertex AI and build on it can learn how from a dedicated course. Early on, one lesson deals with setting up Vertex AI, and the lessons after it turn to making requests and holding multi-turn conversations. The course is named "Claude with Google Cloud's Vertex AI," and Claude Academy hosts it at academy.claude.com.